Picture an internal MCP server, reached through a tunnel, whose data should be authorized per user. The tunnel's transport authentication is one defense, and the server should have another that also supports user-level authorization at the data layer. For MCP tunnels on Claude Platform, in research preview, the recommendation is to require OAuth on that server and on all other upstream servers, following the MCP authorization spec at https://modelcontextprotocol.io/specification/2025-11-25/basic/authorization.